When Claude is helping a user test a skill and has to spawn a subagent for a specialized job, such as grading outputs, comparing two outputs blind, or working out why one version won, it has written instructions for each of those jobs. Anthropic's skill-creator skill, found in the claude-plugins-official repository on GitHub, keeps them in its `agents/` directory as `agents/grader.md`, `agents/comparator.md` and `agents/analyzer.md`. Claude is directed to read a file at the point where the matching subagent is needed.